The `dpa-review` skill in Anthropic's claude-for-legal repository lists tasks that it leaves to others when reviewing a Data Processing Agreement (DPA). It does not carry out the Transfer Impact Assessment for cross-border data transfers; it flags when one is needed. It also does not decide whether to accept DPA terms that fall outside the fallback positions in the team's playbook. Those terms are routed according to the escalation table.